**`ToolError` in a Python MCP server**

`ToolError` is the exception a tool raises in a Model Context Protocol (MCP) server written with the Python SDK (2.4.0 or higher) when something fails. The client receives it as a tool result marked as an error, which lets the language model see what went wrong. The weather server's `get_forecast` tool raises one when its request to the National Weather Service comes back empty; `make_nws_request` is the server's helper that returns `None` on failure.

```python
forecast_data = await make_nws_request(forecast_url)

if not forecast_data:
    raise ToolError("Unable to fetch detailed forecast.")
```